**If the Claude API can't validate my credit token after a refusal, am I charged for that retry?**

That depends on the redemption mode. Fallback credit, a beta feature of the Claude API, lets you retry a refused request on another model without paying to cache the conversation twice. The retry presents the token from `stop_details.fallback_credit_token`, and the API checks it.

In `strict` mode, a failed token check ends the retry with a 400 error, and nothing is billed. In `best_effort` mode, the retry goes ahead, so you receive a response and pay the normal price for it.

One exception applies to `best_effort`. If the retry continues a partial response and its token fails, models that reject prefill still return a 400 error.